A university's course-catalog checker links each working agent to the page for its saved configuration. The links work for the agents the team set up, but the helpers that the lead agent dreamed up for individual departments have no identifier to link to.

Nothing is missing from the response. In Claude Managed Agents (beta), each agent in a multiagent session runs in a thread, described by a `SessionThread`. When the coordinator or a dynamic workflow (a run the agent starts for work with many pieces) defines an agent, that thread's `agent` field has the `inline` form. It is the session agent's config with `id`, `version` and `multiagent` removed, and with its own `name`, `description` and `system`.

For those rows, the checker should drop the link and display the inline `name`, `description` and `system` prompt, which are the fields that set each department's helper apart.